**Same request body works in one deployment and gets a 400 in another. What differs?**

```text
fallbacks: Extra inputs are not permitted
```

Compare two things: the beta header and the platform. This 400 `invalid_request_error` has one cause for each.

If the failing request carries no accepted `server-side-fallback` beta, the API won't take the `fallbacks` field. Send `server-side-fallback-2026-07-01` and try again.

If the header is correct, the platform itself may not take the field. Server-side fallback, where the API retries a refused request on another model, is in beta on the Claude API and on Claude Models on Google Cloud (Anthropic managed). Where the field isn't accepted, switch to client-side fallback.